**Did Anthropic treat the April 2025 version of Claude's Research as finished, or did it say more was on the way?**

Anthropic said more was coming. In the April 15, 2025 post that introduced Research and the Google Workspace integration, it called the release "just the beginning of updates to make Claude an even better collaborator." It named two plans for the coming weeks: expanding the range of content sources available, and expanding Claude's ability to do research in more depth. Research itself, which has Claude run multiple searches across the web and a user's work context, was in early beta at that point.